A software architect at a logistics company has three kinds of data to store on AWS: order records, readings that stream in from trucks every minute, and a web of connections between depots and routes. She doubts that one kind of storage suits all three and wants help both choosing and running whatever she picks.

The AWS Core plugin, from the Claude plugin marketplace, includes skills to select and operate databases. Its listing says these skills span seven kinds of engine: relational, key-value, document, wide-column, graph, time-series, and in-memory. That range matters to her because she is weighing relational, time-series and graph engines side by side, and all three are included. The two verbs matter too. "Select" covers the decision she faces now, and "operate" covers the work after it is made. She can find AWS Core at claude.com/marketplace/plugins/aws-core.